Late on a Friday, Hana discovers that an API key was pasted into a public code repository. She sends a request to shut the key off, and the server answers with an error in the 500 range. She is tempted to assume that it went through and go home.

That assumption is unsafe. When the Claude API's Revoke API Key endpoint, `POST /v1/organizations/api_keys/{api_key_id}/revoke`, returns a 5xx error, the API key might still work. The correct response is to send the same revoke request again.

Hana repeats the call until it no longer fails with a 5xx status. A successful revocation sets the key's `status` to `archived`, and requests that use the key are refused from then on. The change is permanent and can't be undone, which in the case of a leaked key is exactly her aim.